**Q: Our dashboard marks a Managed Agents workflow run green with "Success" whenever the result comes back `completed`. That's what it means, right?**

That label claims more than the event does. In Claude Managed Agents (beta), a workflow run is background work that executes a plan, a program the session's agent wrote. When the `workflow_run.status_ended` event has a `result.type` of `completed`, it means only that this plan finished. It does not say whether the work succeeded. "Finished" is an accurate label for this result, and judging success takes a separate check of the work itself. The other two result types are `error`, for a run that failed or reached its time limit, and `stopped`, for a run the agent stopped.